**Late or skipped runs and restricted resources**

A run that starts behind schedule, or doesn't happen at all, is a known possibility on a self-hosted Claude Managed Agents server. So are additional restrictions, beyond those of the hosted service, on what such a run's deployment is able to use. Both belong to the differences that affect scheduled deployments when you host the server yourself.